# Architecture sketch: a home-renovation estimator built on the Claude API

Homeowners upload room photos, contractor quotes as PDFs and material price tables. A Claude agent then works through a long tool loop to produce an estimate. Context cost is managed at three stages.

**At the door.** Users can submit input of any size, so token counting acts as an ingestion gate that checks an upload before it becomes part of a request.

**In preparation.** Photos are downscaled to what the task needs. Quotes and price tables go through the Files API together with code execution, because there are line items to extract and totals to compute. A file with nothing to extract or compute would skip this route, since the code execution sandbox would only add tokens.

**During the loop.** The lever depends on where the bulk originates.

- Comparing supplier listings for one material is a self-contained step with bulky intermediates. It goes to a subagent, optionally on a cheaper model. Judging whether two quotes conflict stays with the main model, which needs that intermediate context to judge well.
- Tool results that pile up over many turns call for server-side context editing or server-side compaction. A client-side prune at natural boundaries, such as finishing a room, is the third option.

Trimming history has a price. Any edit breaks the prompt cache from the edited point onward. A client-side edit of earlier turns additionally invalidates later thinking on models that run the preserved-thinking check, so the prune has to be gated on those models. Single-room jobs get none of the three techniques because their loops are short. Measurements that the final estimate depends on are never cleared, because removing content that is still needed defeats the purpose.